**Q: I own our Claude organization and want to add the Databricks connectors today. Can I do it all from the Claude side, or does someone have to touch Databricks first?**

Someone has to prepare Databricks first. Before you start adding the connectors in Claude, ask a Databricks workspace admin to turn on **Managed MCP Servers**. That setting is on the workspace **Previews** page in Databricks.

A second step applies only to some workspaces. If your Databricks workspace restricts incoming IP addresses, the admin also needs to allow Claude's IP addresses. After those tasks are done, you continue in Claude under Organization settings > Connectors, where each Databricks server (Functions Server, AI Search Server, Genie Agent Server) is added as its own custom connector.